An IT lead at an engineering firm on Claude's Enterprise plan gets a ticket: the in-house team built a parts-lookup app, but staff can't launch it from the **Artifacts** page. Their message boxes still show a **Chat** or **Cowork** choice.

That choice signals that the accounts don't have the unified Claude experience, which merges chat and Cowork. MCP App entry points, the marks that put an app on the **Artifacts** page, require it. On Team and Enterprise plans, the control belongs to an Owner or Primary Owner. It is the **Chat and Cowork unified** setting, found under **Organization settings > Capabilities** at claude.ai/admin-settings/capabilities. If the IT lead holds neither role, the request goes to someone who does. The other listing conditions for the tool, connector and organization still need to be met.